A developer who knows how the Claude API names models of the Claude 4.6 generation and later has no new ID format to learn for Google Cloud. The dateless pattern `claude-{name}-{major}[-{minor}]`, as in `claude-sonnet-4-6`, carries over without the `anthropic.` prefix that Amazon Bedrock uses. For these generations, the format matches the Claude API on Claude Models on Google Cloud (Anthropic managed) and on Claude Models on Google Cloud (Google managed).